**Q: How do I cap spend per seat in Claude Desktop on a third-party provider?**

Claude Desktop on 3P (the desktop app running inference through your own provider) has no seats, and claude.ai spend limits don't exist there either. The app offers a token limit instead: `inferenceMaxTokensPerWindow` restricts each user's tokens per window on each device. It does nothing unless you also set `inferenceTokenWindowHours`.

Don't treat that limit as a ceiling on your bill. Cached tokens aren't counted toward it, so it doesn't cap what the provider charges. For budgets, alerts, and quotas, use your cloud provider's tools.